**How five revenue totals become one winner**

Five sums sit in a Python dict, one each for West, East, Central, North and South, and only the largest matters. Claude Sonnet 5.6 can build that dict by awaiting a `query_database` tool per region, decoding every result with `json.loads` and adding up `row["revenue"]`. Selecting and printing the highest entry comes last:

```python
results = {}
for region in ["West", "East", "Central", "North", "South"]:
    rows = json.loads(await query_database({"sql": f"<sql for {region}>"}))
    results[region] = sum(row["revenue"] for row in rows)

top_region = max(results.items(), key=lambda item: item[1])
print(f"Top region: {top_region[0]} with ${top_region[1]:,} in revenue")
```

Such a script is an instance of batch processing with loops in programmatic tool calling on the Claude API, which depends on code execution tool version `code_execution_20260120` or later.